Opening a fresh terminal means repeating one command before using the `ant` CLI with a self-hosted Claude Managed Agents server. The setting is made per terminal, its value must match the URL the developer gave to `cma-server-admin login`, and the developer dedicates a terminal to that server. Two programs stay out of that terminal, `docker compose` and Claude Code, because they read the same setting. The command is `export ANTHROPIC_BASE_URL=https://cma.example.com`, with the server's actual URL in place of the example.